Compare two role orders in a Claude Messages API request, each containing an `assistant` message that the developer wrote:

- `user`, `assistant`, `user`
- `user`, `assistant`

Claude Opus 5.6 takes the first order as a multi-turn conversation. The second order gets a 400 error on Claude Opus 5.6 and on every other model outside the Claude 4.5 and earlier group; the Claude API errors page lists it as "Prefill not supported". The only difference is that the `assistant` message is last, and that position makes it a prefill.